"Renewal resets to list" turns an exception into the rule when a clause's reset applies to promotional or one-time priced subscriptions, whereas "For promotional pricing, renewal resets to list" keeps the condition and is a fair paraphrase. The contrast illustrates what to do when a contract clause's full conditional sentence is too long for a business summary's length cap: paraphrase it instead of cutting it short. This instruction appears in the stakeholder-summary skill of the commercial-legal plugin, in Anthropic's claude-for-legal GitHub repository.